**What kinds of Mac apps does the Zoom plugin for Claude describe for the Video SDK?**

The Zoom plugin is a partner-built Claude plugin for planning, building and debugging Zoom integrations, kept in the anthropics/knowledge-work-plugins GitHub repository. Its Video SDK reference for macOS names five high-level scenarios:

1. A pro desktop collaboration client.
2. A broadcast control workstation.
3. A support command center.
4. Creative studio review rooms.
5. Internal operations and runbooks.

The list lives in `partner-built/zoom-plugin/skills/video-sdk/macos/scenarios/high-level-scenarios.md`. Each scenario gets two short points that describe the kind of app and its main features.